The storage quota of the Claude Files API is 1 TB per organization, counted across all stored files, alongside a per-file maximum of 500 MB. Expiration affects the quota: when a file passes its `expires_at` timestamp, its content stops being retrievable through the API and is released from the organization's total. Files uploaded without an expiration persist until they are deleted.